Archiving a coupon, a bundle, a one-time product or a subscription product each has its own tool in one Claude marketplace ecommerce plugin: `archive_coupon`, `archive_bundle`, `archive_one_time_product` and `archive_subscription_product`. The same pattern extends to bundle plans, collections, inventory items, orders, plans and variants, through `archive_bundle_plan`, `archive_collection`, `archive_inventory_item`, `archive_order`, `archive_plan` and `archive_variant`. The plugin that lists these archive tools is Subbly.